**Q: Which limit periods can a Claude Code status line script see for a claude.ai subscription? Just the short one?**

It can see up to two. The `rate_limits` object in the JSON that Claude Code pipes to your status line script can hold `five_hour`, a rolling five-hour window, and `seven_day`, the weekly window. Each reports `used_percentage` and `resets_at`. In Bash:

```bash
input=$(cat)
FIVE_H=$(echo "$input" | jq -r '.rate_limits.five_hour.used_percentage // empty')
WEEK=$(echo "$input" | jq -r '.rate_limits.seven_day.used_percentage // empty')
```

Check each window separately instead of assuming both exist. Among subscribers, `rate_limits` is provided for Pro, Max, and Ultra plans, and only after the first API response. Behind a Claude apps gateway with spend limits, you read `spend_limit` from the same object.